**I've used Claude for a long time and want control over what it carries between chats. With memory, who picks what gets saved, and is there another way to do it?**

With Claude's memory, Claude picks. Memory is context that persists from one chat to the next, and when it is turned on, Claude takes notes on what you tell it and decides which things are worth keeping. That question of who decides is what sets memory apart. The alternative is to manage the context yourself, in a folder of files that Claude can open. In that arrangement you choose the contents: the folder holds exactly what you put there, and keeping it up to date is your job.